On the CI machines of a wedding planning platform, only `AWS_DEFAULT_REGION` is set. A developer adding a TypeScript job that drafts vendor emails with Claude wonders whether she must write a wrapper that copies this value into the client.

No wrapper is needed. With Claude in Amazon Bedrock on the `bedrock-mantle` endpoint, there are two direct ways to choose a region: pass it when creating the SDK client, or set the `AWS_REGION` environment variable. When neither is done, every SDK except Java tries `AWS_DEFAULT_REGION`, so her TypeScript client picks up the CI value. To fix the region in code, she can write:

```typescript
import { AnthropicBedrockMantle } from "@anthropic-ai/bedrock-sdk";

const client = new AnthropicBedrockMantle({
  awsRegion: "us-east-1"
});
```

The Java SDK behaves differently, reading the environment only through `BedrockMantleBackend.fromEnv()`.